The ci-review skill, which the GitHub Action of the Claude Security plugin for Claude Code runs, tells Claude to ask no questions at any point. The plugin's scan has a fixed start confirmation, and invoking ci-review counts as the user's "Yes" to it. Where one of the plugin's recipes (the step-by-step job files that ci-review follows) would ask something, Claude is to take the recipe's "I don't know" default and say what it chose.